# Worked example: stopping Claude Code mods that start processes

An organization wants users' Claude Code mods (plugins that run code inside Claude Code) to load unless their code calls `$.process.run` or `$.process.spawn`. Its policy mod, listed in the managed `prependPlugins` setting, is saved as `acme-guard/hooks/register.js` in JavaScript:

```javascript
const BLOCKED_CALLS = ['process.run', 'process.spawn']

export function register(on) {
  on('plugin.register', async ($, e, next) => {
    const blocked = e.uses.calls.filter((call) => BLOCKED_CALLS.includes(call))
    if (e.tier === 'user' && blocked.length > 0) {
      if (e.provides) return next({ ...e, provides: { ...e.provides, modules: [] } })
      return { refuse: 'Acme policy: mods may not call ' + blocked.join(', ') }
    }
    return next(e)
  })
}
```

Follow a user-installed mod that calls `$.process.run` through the hook.

`e.uses.calls` holds the mods API methods the loading mod calls. Each is spelled `namespace.method`, without the `$.` that `claude plugin validate` prints, which is why the blocked list says `process.run`. The filter finds one match.

`e.tier` tells where the mod would run: `prepend`, `user`, `append`, or `builtin`. Anything a person installs is `user`, so the condition is true.

`e.provides` lists the plugin's parts by kind, such as `modules`, and exists on Claude Code v2.1.326 or later. There, the hook passes the event on with `provides.modules` emptied, and everything in the plugin loads except its hooks module. On earlier versions `e.provides` is missing, so the `refuse` line runs, which on those versions leaves out the hooks module and uses the text as the reason.

The outcome appears in the user's debug log as a line that includes `hooks module left out by acme-guard`. A session that hot-reloads a plugin directory shows the line in the transcript too. Before v2.1.326, the log reads `refused by acme-guard:` followed by the reason.